A company might log the tokens of each Claude API response and treat the total as its usage record. It can also obtain precise token counts and usage patterns for the organization, rather than trusting that log alone. Its finance and accounting staff can likewise compare in-house records against what Anthropic bills. For Claude Console organizations, both needs are served by the legacy Usage and Cost API.